The cloud platform decides which retired Claude Sonnet model a team can still reach. On Amazon Bedrock (bedrock-runtime), the version exempt from retirement is Claude Sonnet 4.5. On Claude Models on Google Cloud (Google managed), it is Claude Sonnet 4. Both cost $3 input and $15 output per MTok, meaning per million tokens, and both are limited to 200K tokens of context and 64K tokens of output.